**How someone else can run up charges on a Claude Console account**

Committing a plaintext credential to a public GitHub repository, or typing it into a third-party tool, can let a stranger call the Claude API at the account owner's expense. These two accidents are among the most common ways that the credential leaks. Whoever gets hold of it and uses it incurs charges on the owner's behalf, in the same way that a stolen credit card number bills the cardholder. The credential at stake is the Claude API key, which enables access to the Claude API.